A publishing company rewrites the service behind its manuscript-formatting agent, moving from TypeScript to Go. Before the rewrite, a stuck call to the typesetting server failed in around a minute. Now it takes more than five, and the team suspects a bug in the port.

The change is expected on Claude Managed Agents (beta) with a self-hosted worker, the process that runs sessions on the company's hosts. When the MCP client has no timeout, a hung call to a wrapped MCP server becomes an error tool result only at a backstop, and the backstop depends on the SDK. TypeScript's is the MCP SDK's default request timeout, about a minute. Go's is the worker's tool call limit, 325 seconds. Python would have given the same result as Go, since it also uses the 325-second tool call limit. The team had been leaning on a default, and the setting to add is a timeout on the Go worker's MCP client.